On Monday morning, the operations lead for a sports-results website sees an odd spike in weekend traffic. Her site is already protected by Arcjet, a runtime security platform, and she wants help working out whether the spike was an attack and what to change if it was.

The Arcjet plugin in the Claude marketplace includes a component called `security-analyst` for this kind of work. The listing describes it as an "Arcjet security analyst" with four duties: it monitors traffic, investigates threats, manages remote rules, and provides security recommendations. It does this using the Arcjet MCP server, where MCP stands for Model Context Protocol, together with the Arcjet CLI, the command-line tool. Her question about the spike falls under monitoring and investigation, and her question about what to change falls under rule management and recommendations.